# Fork or params? Choosing a route to new tools in a C# thread

Suppose a C# travel assistant runs on a message thread, the Claude Messages API beta that keeps a conversation server-side for a short time. The helper needs `Anthropic` 13.2.0 or later and is an extension method in `Anthropic.Helpers.Beta`. Its `Messages` property is required, so it is set even when empty:

```csharp
var thread = client.Beta.Messages.Thread(new ThreadCreateParams { ..., Messages = [] });
await thread.Send(...);
```

Ten turns in, the user wants to book, and the assistant needs a booking tool. Editing `tools` on the live thread won't work: once a response exists, the helper refuses a turn whose `system` or `tools` differ. Two routes lead to a new thread, and each sends the whole conversation in a fresh create request.

| Route | Steps | Earlier thinking blocks |
| --- | --- | --- |
| Fork | Fork the thread, then update the fork before its first turn | Kept |
| Params | Start a new thread from the helper's params | Can be removed from `messages` |

**Pick params, with the blocks removed,** when the conversation holds `thinking` or `redacted_thinking` blocks and the model is Claude Fable 5.2, Claude Mythos 5.2, Claude Fable 5.1, Claude Mythos 5.1, Claude Opus 5.6, Claude Opus 5.5, Claude Sonnet 5.6, Claude Sonnet 5.5 or Claude Haiku 5.5. On these models a changed `system` or `tools` invalidates those blocks, and the create request can return a 400. A fork carries the blocks along, so it can't avoid the problem. The cost is that these models reply without the reasoning that was removed.

**Either route suits** a conversation that contains no such blocks.